**Q: With the Claude Cookbook Slack data bot, I assume each message is a one-off request, so a follow-up question means attaching the CSV again and starting over. Right?**

No. In the Python recipe "Build a Slack data analyst bot with Claude Managed Agents" (Claude Cookbook, April 8, 2026), follow-up messages in the same Slack thread continue the same Managed Agents session, so the exchange is multi-turn.

When someone first mentions the bot with a question and a CSV, three things happen in order:

1. The bot uploads the CSV and starts a Claude Managed Agents session.
2. It streams the agent's progress back to the thread as updates.
3. It posts the finished report to the thread.

Replies in that thread then go to the session that produced the report.